**Three habits that keep Claude Fable 5.2 thinking blocks valid**

A request that returns a thinking block to Claude Fable 5.2 after earlier content changed gets a 400 error by default. Code that manages its own `messages` array avoids this with three habits:

1. Set the `system` prompt and `tools` once, when the session begins.
2. Deliver later instruction or tool changes as `role: "system"` messages, provided the platform supports mid-conversation system messages.
3. Shorten long context server-side instead of deleting or rewriting turns in the client.

Together these make up an append-only history.